Every few hours, a ferry-timetable app sends Claude the latest harbor notices along with the same definition of fields: route, departure time, status. Its developer has heard that something in these requests is kept for a day, and assumes the day starts when the definition is first sent.

The field definition is a JSON schema, and the feature is structured outputs, which makes Claude's response follow that schema. Under the feature's qualified zero data retention (ZDR) terms, the cache period is up to 24 hours, counted from the schema's last use rather than its first. For the ferry app, the request that matters is the most recent one carrying that schema.

Nothing else in the request is cached. The harbor notices in the prompt and the JSON that Claude returns are not stored. Restrictions also apply to Covered Models.